The Mailopoly Switchboard is a feature described in the listing for Mailopoly, an email plugin in the Claude marketplace on claude.com. The listing presents Mailopoly as the place where a user's agents meet. Through the Switchboard, it says, an assistant can message the user in their inbox and on their phone, and it can ask a question and wait for the answer.